A developer on a real-estate listings app opens the Claude Console from a café and gets a page titled **Your current network can’t access this organization**. The company uses IP allowlisting (beta), and the café's address isn't on its list.

The first remedy is to reconnect from a listed network, such as the office network or the company VPN, and click **Try again**. If the page has no such button, reloading it serves instead.

When no listed network is within reach, the developer can ask an admin or owner who is on a listed network to add the address. In a Claude Enterprise organization, that person must be an owner or primary owner, because admins there can't change the list. A change to the list can take up to 15 minutes to apply.